**Q: I'm new to plugins and not very technical. With Subtotal: For Shoppers I can just ask Claude normal questions about my shopping, right? No special commands?**

That's right. Subtotal: For Shoppers, a plugin in the Claude marketplace, lets you ask about your purchases in plain English, using the history from the retail accounts that you have linked through Subtotal. Its listing gives three kinds of question as examples: what you spent at a retailer last month, your purchases in a category, and the items in an order. If you have linked a Walmart account, for instance, you could write "What did I spend at Walmart last month?" or ask which items were in one of your Walmart orders.